An HR business partner has heard that her company's Claude setup can plan hiring in a new country, but she cannot find a way to run the planning framework by its own name. That is by design. In the employment-legal plugin of Anthropic's claude-for-legal repository, the `international-expansion` skill is reference material that users do not invoke directly. Its frontmatter, the settings block at the top of `SKILL.md`, includes these lines:

```
name: international-expansion
user-invocable: false
```

The skill's description says it is "Loaded by /expansion-kickoff and /expansion-update; not invoked directly." To use the framework, she runs one of those two commands, and the command loads the skill with its intake questions, its structure framing, its outside-counsel briefing request and its gap tracker.